Prompt caching for the advisor in Claude Managed Agents (beta) is automatic. The advisor is the model that a session's primary thread consults mid-turn, and the platform handles caching on its side without any setup from the developer. An enabled `advisor` setting has exactly two fields, `type` and `model`, and neither one controls caching:

```json
{"type": "enabled", "model": "claude-opus-5-6"}
```